A researcher who scripts her lab's analysis pipeline learns that her coding assistant resends the whole conversation each turn. She worries she is paying full price for the same text over and over.

Prompt caching prevents that, as Lydia Hallie's August 14, 2026 article on Claude Code explains. When a request starts with exactly the same tokens as one the server just saw, the state for that shared beginning comes out the same. The server keeps it and only prefills, meaning reads and computes, whatever comes after.

Reading from the cache costs a fraction of the input price, which varies by model, because the server loads the state instead of computing it. Writing to the cache costs more than normal input, up to 2x, since the server must hold on to the state. The write happens once per token, while the cheap reads recur on every later turn.